A theater stage manager, Ingrid, ticked a box on the task board shown in her Claude conversation, assuming a confirmation would pop up first. None did, and the task was already marked done in the tracker.

That is how interactive connectors can behave. An interactive connector displays an app from its service inside the conversation, and that app can use its own connector's tools without a prompt, such as when Ingrid selects something in it. It acts within the access she allowed when she connected the connector, and the change can happen in the service immediately.

This differs from Claude itself using one of the connector's tools, where her settings decide when Claude asks. Inside the app, Ingrid should check what a button does before selecting it, as she would on the service's own site.